`/list-services` and `/services/{name}` are the discovery and proxy routes of the Claude Tag gateway sample (anthropics/claude-tag-wif-gateway-sample). Both answer directly whether or not the request path ends in a trailing slash, and the gateway sends no redirect to add or remove one. A redirect would name the address the gateway sees, and that address can differ from the one the agent called.